`createParamsBuilder.build()` is called once per request in a manual tool-use loop written with the Anthropic Java SDK's beta message types. The loop keeps a single `MessageCreateParams.Builder`, here set up for `Model.CLAUDE_OPUS_5_6`, and appends every turn to it. Since the model can request more tools after reading results, the loop continues while the stop reason is `BetaStopReason.TOOL_USE`. Below, `toolResults` is the `List<BetaContentBlockParam>` built from the current response's tool calls:

```java
BetaMessage response = client.beta().messages().create(createParamsBuilder.build());

while (response.stopReason().map(BetaStopReason.TOOL_USE::equals).orElse(false)) {
    // run the requested tools and build toolResults
    createParamsBuilder
        .addMessage(response)
        .addUserMessageOfContentBlockParams(toolResults);
    response = client.beta().messages().create(createParamsBuilder.build());
}
```